Most of a working Claude API compaction loop survives intact when recent turns need to stay verbatim. Its `stop_reason` test, its handling of requests after the history is replaced, and its way of continuing from the summary all remain valid. Only the input and the rebuild differ: pass the older messages instead of everything, and assemble the new history as returned message plus recent turns instead of the returned message alone. The result of those two edits is keep-tail compaction, in beta under `compact-2026-09-04`.